**Q: Anthropic's subagent migration kit is just a wrapper that strings the Claude API skills together, right? And can I test it before pointing it at my production agent?**

Yes on both counts. The migration kit, described in Anthropic's October 22, 2026 article on folding subagents into a main agent loop, chains `/claude-api build-eval`, `/claude-api prompt-audit`, `/claude-api hillclimb` and `/claude-api cost-optimize` into one guided workflow. That workflow assesses a multi-agent system and helps move it to a single agent loop, in which one model with one context window runs the tools and decides each step. A demo comes with the kit, and you can try it on a mock system before running the kit on your real agent.